A shift lead at a grocery delivery service rewrote Claude's instructions in her Slack channel at noon. By evening they were gone, replaced right after a developer reran a setup script.

The script calls the Claude Tag API, the beta API through which Claude Enterprise organizations configure Claude Tag (Claude as a Slack teammate). In Python:

```python
import anthropic

client = anthropic.Anthropic()

channel = client.beta.organization.claude_tag.slack_channels.create(
    slack={"workspace_id": "T01ABCD2EFG", "channel_id": "C05HJKL6MNP"},
    settings={"instructions": "Answer in the language of the question."},
)
```

For a channel that is already set up, this request replaces the settings it sends and keeps the others. It came after the noon edit, so it won. The rule runs both ways: an API change overrides an earlier manual one from claude.ai or Slack, and a later manual change overrides the API's value. Hand edits worth keeping belong in the script's input before the next run.